The product owner of a chess-free puzzle site for escape-room designers asks to move clue review from the second-highest Claude setting to the highest, expecting a modest bump in usage. Measurements of effort, the setting for how many tokens Claude spends on a response, suggest checking first. In Anthropic's three runs on Claude Opus 5.5, the step from `xhigh` to `max` was the biggest of all the steps. Output tokens rose from 655–722 to 3,352–6,835, about 5–10 times as many, and thinking tokens rose from 234–275 to 2,958–6,427. Those counts depend on the prompt and the model. The guidance for `max` is to use it only where a gain has been measured, so the team should send real clues with `output_config={"effort": "xhigh"}` and `output_config={"effort": "max"}` in the Anthropic Python SDK, on a model that supports both, and compare the reviews.